**Question:** My Claude Messages API request declares several client tools, and most of them return links. I only want web fetch to follow links from my `lookup_article` tool. Possible?

**Answer:** Yes. On the `web_fetch_20250910` tool, `url_sources.client_tool_results` sets which client tools' results contribute fetchable URLs. It takes `{"type": "all"}`, `{"type": "none"}`, or an `only` or `except` list of client tool names from `tools[]`. An `only` list suits your case, provided `lookup_article` is declared in the same `tools` array:

```json
{
  "type": "web_fetch_20250910",
  "name": "web_fetch",
  "url_sources": {
    "client_tool_results": {
      "type": "only",
      "tools": [{"type": "tool_reference", "name": "lookup_article"}]
    }
  }
}
```

This field governs client tool results alone. Server tool results and URLs in user messages have their own fields, `server_tool_results` and `user_input`.